"Resume scans" is the control that a project's owner can click when the project arrives paused in the latest version of Claude Security after moving from the retired earlier version. Clicking it turns on continuous monitoring. Projects that had a schedule on normally start continuous monitoring by themselves. Either way, the monitoring is charged at token cost, as Anthropic's Claude changelog entry dated November 23, 2026 states.